**The life of a credential in a Claude Tag Bundle**

A Claude Tag Bundle is an object whose grants are used by Claude Tag sessions, and a credential is one such grant. The beta Organization API manages a credential through four stages.

**1. Creation.** Create Bundle Credential is `POST /v1/organizations/claude_tag/bundles/{bundle_id}/credentials`. Once it succeeds, sessions that use the Bundle can reach the credential's hosts and paths with any HTTP method, and Claude Tag adds the credential to those requests. Claude's fetch tool is excluded in an Anthropic-hosted environment, as are API requests and Git operations on GitHub. The secret is not tried against the service. A caller that meets a timeout or a 5xx error can resend the request, and a 409 response shows that the credential was stored.

**2. Inspection.** List Bundle Credentials, a `GET` on the same path, returns the newest credential first by `created_at`. Get Bundle Credential, a `GET` on `.../credentials/{credential_id}`, returns one. No response returns the secret, including the response to the creation.

**3. Change.** Update Bundle Credential, a `POST` to `.../credentials/{credential_id}`, preserves the identifier and any field left out. If it refuses any field, it stores none of them. The secret has to be sent in two cases: the update changes a setting in `auth`, or it lets the credential match requests that it did not match before. Credentials whose `read_only` is true are changed in claude.ai.

**4. Deletion.** Delete Bundle Credential, a `DELETE` on `.../credentials/{credential_id}`, removes the credential together with the host access that it gave. Claude Tag stops sending it within about a minute. The deletion is permanent, and it does not revoke the secret at the service.